**How long does a teammate's prompt cache last?**

*I'm on a Claude subscription and assumed my Claude Code teammates get the same cache lifetime as the main conversation. True for in-process ones?*

It isn't. In an agent team (experimental, off by default), requests from a teammate in the in-process display mode sit outside the main conversation's cache TTL bucket, TTL being how long the cache lives. By default that teammate's prompt cache lasts five minutes, and a Claude subscription doesn't change this. For a one-hour lifetime, set `subagentPromptCacheTtl` to `1h`. Weigh the cost before switching, because 1-hour cache writes are billed by the API at a higher rate.